**`BetaClaudeTagSettingSource` types**

`BetaClaudeTagSettingSource` tells, in Claude Tag responses from the beta Claude API, which settings level a value comes from. Four of its types are these:

- `"slack_channel"`: the addressed channel itself, with a `slack_channel_id` starting with `slch_`.
- `"slack_workspace"`: one of the organization's workspaces, with a `slack_workspace_id` starting with `slws_`.
- `"slack_default"`: the organization's Slack defaults, which have no identifier.
- `"default"`: no level sets a value, so the built-in default applies.

```json
{ "type": "slack_default" }
```